**`anthropic.tool.evaluated_permission`**

`anthropic.tool.evaluated_permission` is a string attribute on OpenTelemetry tool spans. It records the result of evaluating the permission policy for one tool use, and its value is either `allow` or `ask`. The attribute appears only on the tool spans that the Claude API emits in Managed Agents sessions. Spans that the Anthropic SDK emits don't have it, and neither do the API's tool spans for Messages API requests.